**`moved_by_owner` on folder move activities**

`moved_by_owner` is an optional boolean on the `claude_artifact_folder_moved` activity, which the Claude Compliance API activity feed (`GET /v1/compliance/activities`) returns when a folder for artifacts was moved into, out of or between other folders. The value is true when the person who moved the folder was its owner. It is false when someone other than the owner moved the folder.